More agent observability and ways to test agents in production were what customers wanted, according to Zendesk's Director of AI/ML, Abhinay Kathuria, who said Zendesk needs the same things internally. The company was shipping A/B testing, simulated conversations and a log that records every tool call. Control over permitted actions rests with customers, who choose what each of their Claude-powered Zendesk custom agents may do.